**Q: How do you grade an AI-generated circuit when the datasheet doesn't pin down one right answer?**

Anthropic and Diode Computers faced this in their reference design task, described on December 12, 2025. Chip documentation is often underspecified about the exact components and parameters required for operation, so each reference design was graded with a custom testbench. The testbench avoided absolute assertions about the presence of individual components, such as "a 20uF capacitor between power and ground." Instead, it encoded higher-level requirements, such as "at least 22uF of capacitance between power and ground." Anthropic says this approach keeps the signal the model gets accurate but not overly restrictive.